**How to Name an Exact Path in srt Settings**

In Anthropic Sandbox Runtime (srt), a filesystem string containing `*`, `?`, `[` or `]` is treated as a glob pattern. When the entry should name one path and nothing else, mark it as literal.

**1. Replace the string with an object.**

```json
{
  "filesystem": {
    "denyWrite": [{ "path": "/work/*.env", "literal": true }]
  }
}
```

A marked entry is never a pattern, whether or not the path exists. It can therefore deny a file that is not there yet, in a folder that is not there yet.

**2. Use the form only where it is accepted.** `denyRead`, `allowRead`, `allowWrite` and `denyWrite` take it, and `credentials.files` does not. srt rejects an object that lacks `"literal": true` or that has any other key.

**3. Write the path with the resolution rules in mind.** `~` and relative paths are resolved just as they are for a string. Symbolic links are followed as for any path without glob characters, and a marked allow has no check for them. A `/**` at the end is part of the name, so it does not mean "everything below".

**4. Check the platform limits.** On Linux, a `denyRead` for a path that does not exist when the command is wrapped for the sandbox hides nothing in that command, and marking the entry does not change this. On Windows, `*` and `?` cannot be part of a name, so a marked path holding either is skipped; the entry shown above would be skipped there. Windows also reads a UNC pattern, one that points at a network share, as a pattern only, because finding out what exists would mean asking the share.